profit-by-listing is among the five skills included in Sale & Profit Check for Etsy, a Claude marketplace plugin. It shows profit and margin for each Etsy listing at the current price, after Etsy fees and cost, ordered lowest first. The skill is meant for when a seller asks which listings make money or wants a margin report.